**Rust SDK calls for Claude async tools**

`WaitTool20261101::new()` creates the wait tool in the Claude Rust SDK, and `.add_tool(...)` adds it. The wait tool is part of async tools, the Messages API feature for answering a slow call first with a running result and later with a final one. `ToolResultBlockParamStatus::Running` is chained onto `call.result("...")` through `.status(...)`. `max_retries(10)` on `anthropic::ClientBuilder` sets 10 retries.

```rust
anthropic::ClientBuilder::from_env().max_retries(10).build()?

.add_tool(WaitTool20261101::new().max_wait_seconds(600))

call.result("...").status(ToolResultBlockParamStatus::Running)
```